**I keep hearing about a "delegation diligence loop" for trusting AI with spreadsheets and numbers. What is it?**

It's a method taught in Claude Academy's Claude 101 course, in a video borrowed from Anthropic's AI Fluency for nonprofits course. You build confidence in an AI's data analysis by testing it on data you have already analyzed yourself, so you know the right answers. The name joins two AI Fluency competencies. Delegation is deciding which work goes to AI and which stays with you. Diligence, here, is checking what the AI can actually do. They form a loop because what you learn from those checks can change what you choose to hand to the AI next time.